To talk to Claude from Go with SigV4 authentication and AWS Marketplace billing on Anthropic's own service, Claude Platform on AWS, a program first fetches the v2 SDK:

```bash
go get github.com/anthropics/anthropic-sdk-go/v2
```

It next imports `github.com/anthropics/anthropic-sdk-go/v2/aws` under an alias and calls a constructor taking two arguments, the context first and the configuration second. An AWS region and a workspace ID must be available, as neither has a fallback. The constructor is `NewClient`:

```go
import anthropicaws "github.com/anthropics/anthropic-sdk-go/v2/aws"

anthropicaws.NewClient(ctx, anthropicaws.ClientConfig{})
```